Some platforms hand a workload its identity provider JWT through the environment, either as a string in `ANTHROPIC_IDENTITY_TOKEN` or as a file path in `ANTHROPIC_IDENTITY_TOKEN_FILE`. The Anthropic SDK can use those variables together with a Workload Identity Federation profile, which is a named configuration file. To get this fallback, leave one entry out of the profile: `authentication.identity_token`.